Once Google Workspace sends the same email through SCIM provisioning and SAML single sign-on, anyone whose Claude Code CLI hit the email mismatch error should authenticate again and check that the email matches the seat provisioned for them. This applies to Claude Enterprise plans and Console organizations that use SCIM provisioning. Members of a Console organization run this command:

```
claude auth login --console --sso
```

Other affected people run the command without the Console flag:

```
claude auth login --sso
```